**Computer use, browser use, Files and Skills in the C# Bedrock package**

Toolsets for computer use and for browser use were added to the Anthropic C# SDK's Amazon Bedrock package on 2026-08-19. That same release marked the Files and Skills APIs as generally available (GA). Anyone tracing when these items were listed for C# Bedrock projects will find them under Anthropic.Bedrock version 0.12.0.